**Quick one: full platform list for Claude API version `2026-10-21`?**

Version `2026-10-21` of the Claude API launched on these platforms:

- The Claude API
- Claude Platform on AWS
- Claude Models on Google Cloud (Anthropic managed)
- Claude Models on Google Cloud (Google managed)
- Microsoft Foundry
- Amazon Bedrock, for Claude 4.7 and later models

Google Cloud appears twice because both offerings were included, the one Anthropic manages and the one Google manages. Claude Platform on AWS and Amazon Bedrock are also separate entries. Bedrock is the one that carries a model condition: if you call a Claude model earlier than 4.7 there, keep the API version you already use.